Marisol, a postdoc in a plant genetics lab, came back from three months of fieldwork intending to pick up an analysis she had left in the Claude Science desktop app. A labmate told her the app was gone, and she worried about where her earlier projects would end up.

The standalone Claude Science desktop app has closed. Claude Science now lives inside Claude, where a user turns it on. Because Marisol used the desktop app before, she can bring what she did there into Claude by going to claude.ai/move-claude-science, the address for adding earlier Claude Science work to Claude. A migration FAQ is also available for people making the move. Her new labmate, who never used the desktop app, only needs to turn on Claude Science in Claude.